Wedding planners using an event-management app ask for a vendor contract in Word, a guest count spreadsheet and a printable PDF itinerary. The app's developer is about to write file-format instructions for each one by hand.

Claude Managed Agents already offers pre-built Anthropic skills for common document tasks: PowerPoint, Excel, Word and PDF. A skill is a reusable resource of expertise that the agent uses when it is relevant. To reference a pre-built one, add an entry to the agent's `skills` array with `type` set to `"anthropic"` and `skill_id` set to the skill's name, such as `"xlsx"`, `"docx"`, `"pptx"` or `"pdf"`. Agent creation uses the `managed-agents-2026-04-01` beta. In TypeScript:

```ts
const agent = await client.beta.agents.create({
  name: "Event Planner",
  model: "claude-opus-5-6",
  system: "You prepare event documents.",
  skills: [
    { type: "anthropic", skill_id: "docx" },
    { type: "anthropic", skill_id: "xlsx" },
    { type: "anthropic", skill_id: "pdf" },
  ],
});
```

Despite the field name, `skill_id` holds a plain name for these skills.